A foundation trustee wants a concrete number before approving money for an AI screening tool, and asks how much more a small staff could actually look at. Anthropic's case study on Brian Impact Foundation gives one figure. In a single year with Claude, the foundation reviewed over 20,000 fellowship candidates, compared with 200 the previous year, which is one hundred times more. The foundation had earlier relied on its expert network to recommend candidates. The case study links the larger pool to a more equitable process for identifying fellowship candidates, because the team of 13 could consider many more innovators.